# Design Note: Enriching and Describing Data from the Official MCP Registry

**Context.** Our catalog pulls listings of Model Context Protocol (MCP) servers from the official MCP Registry, which is currently in preview, and adds information to them. We also publish servers of our own. Three parts of the Registry's Terms of Service shape the design.

**Enrichment.** Developers who publish a server agree that their metadata may become public and that others may process personal information in it, such as a GitHub username, a domain name or details from the server description. The Terms give two examples of such processing by subregistries: adding the number of stars on a GitHub repository, and automated security scanning of the code. We plan both. Publishers waive the rights that some jurisdictions provide to access, rectify, erase, restrict or object to this processing, and that waiver applies to our own listings as well.

**Attribution wording.** We use the name "Official MCP Registry" only where it plainly means the Registry and implies no affiliation, endorsement or sponsorship. Our about page follows a permitted example: "Acme Inc. keeps its data up to date by automatically pulling data from the Official MCP Registry." We do not call our catalog the Registry's website, the premier destination for its data, or its partner.

**Our own submissions.** Submitting data with intent to confuse or mislead is prohibited. We therefore do not repost the same or similar servers under different names, we keep spam and off-topic marketing out of descriptions, and we avoid falsely implying a third party's endorsement or affiliation. Nothing we submit promotes or facilitates disruptive commercial messages, disruptive advertisements or unlawful online gambling.